**If a session names a project, isn't it always reported there?**

*That was my assumption. But a developer used Claude Code on her own machine for a teammate's private project, and the cost shows no project ID.*

The assumption has an exception. In a Usage and Cost Analytics API report grouped by project and project tag, some Claude Code or Cowork usage on a person's own computer gets no project ID when it's for a project that the person can't open.

Another person's private project is one such case. A deleted project and a project outside your organization are others. The row with no project ID has no tag value either, and it's expected. These reports are in beta under the header `analytics-usage-cost-2026-08-24`.